**No build step in my MCP App. Can I still use `app.registerTool` with zod?**

My view script for Claude runs straight in the browser, and I load the MCP Apps SDK from a CDN. I was going to paste these in:

```ts
import { App } from "@modelcontextprotocol/ext-apps";
import { z } from "zod";
```

**Answer:** Those lines import both packages by name, and a browser can't resolve package names. A view script written that way has to go through a bundler.

Since your view loads the SDK from a CDN, register your app tools (the actions Claude can call to change what's on screen) with the `onlisttools` and `oncalltool` handlers and write the JSON Schema yourself. If you do add a bundler, `app.registerTool` needs `@modelcontextprotocol/ext-apps` 1.7.0 or later. App tools aren't available in every organization or conversation.